The IT lead at a car dealership wants a script that creates, inspects, edits and retires the teams of staff who answer one another's ringing phones. In Zoom Phone these operations belong to the Group Call Pickup APIs. The granular OAuth scopes reference in the partner-built Zoom plugin (repository anthropics/knowledge-work-plugins) lists the scope, or permission string, for each endpoint.

The group itself is the `call_pickup_group` resource, and only the action changes from call to call. Adding a group call pickup object uses `write`, getting a group by ID uses `read`, updating its information uses `update`, and deleting uses `delete`:

```
phone:write:call_pickup_group:admin
phone:read:call_pickup_group:admin
phone:update:call_pickup_group:admin
phone:delete:call_pickup_group:admin
```

His script performs all four operations, so it needs all four scopes. Each one also exists with `:master` in place of `:admin`, as in `phone:delete:call_pickup_group:master`.